**Model check and prefix check share a response**

The model check joins the prefix check whenever a harness routes one Claude API conversation to more than one model, for instance a cheaper model for easy turns or a fallback when the primary is unavailable. Replayed `thinking` blocks then face both tests: whether the current model reads blocks from the producing model, and whether the conversation before the block is unchanged. The two checks share the response, so a harness reading it has to account for both.